**Which setting doubles Claude Opus 5.5's rates**

At the list prices of October 16, 2026, Claude Opus 5.5 cost $4.00 for input, $5.00 for cache writes, $0.20 for cache reads and $20.00 for output per million tokens. One request option doubles each of them, to $8.00, $10.00, $0.40 and $40.00. No token type is exempt, so cached input doubles along with output. That option is fast mode, a Claude API beta, and the factor of 2.0 is what the Claude Cookbook's latency optimization notebook applies to its runs.